A graduate student wants a small Python notebook that looks things up on the web for her thesis. So far she has been pasting her API key into a cell, and she is unsure which packages to install.

The Claude Cookbook guide "The one-liner research agent," published September 12, 2025, sets up the Python Claude Agent SDK in three steps. She installs the SDK together with `python-dotenv`, which loads environment variables from a file:

```
pip install -U claude-agent-sdk python-dotenv
```

Next, the key goes into a file named `.env`:

```
ANTHROPIC_API_KEY=your_key_here
```

Finally, the notebook loads that file and names the model:

```python
from dotenv import load_dotenv
load_dotenv()
MODEL = "claude-opus-5-5"
```

Inside a notebook cell, the install command is written `%pip install -U claude-agent-sdk python-dotenv`. The guide expects Python fundamentals, including comfort with async/await.